Out of caution, the developer of an escape-room design tool added a ten-minute pause between the messages that a script sends to its puzzle-writing agent. The runs finish correctly, but they cost more per token than the quick manual tests did.

The pause works against prompt caching in Claude Managed Agents (beta). Cache entries use a 5-minute TTL (time to live) by default. Back-to-back turns inside that window benefit from cache reads, which reduce per-token cost, and a ten-minute gap falls outside it. The price of a cache read differs by model.

Shorten the pause to under five minutes, then fetch the session once it is idle and check `usage`. The field `cache_read_input_tokens` shows tokens read from the cache. The `cache_creation` object reports cache-creation tokens by lifetime, under `ephemeral_5m_input_tokens` and `ephemeral_1h_input_tokens`.